**Experiment log: tuning a contract-summary agent over three runs**

*Setup.* Claude Managed Agents (beta), dynamic workflows enabled. The agent writes a workflow for each run; getting its text means asking the agent in a paid turn, and the reply is the agent's copy.

*Run 1.* First run since I edited the system prompt, which by itself makes the workflow worth reading. The run was still open when I looked. It was not paused, its state was clear and it was not going to take hours, so I waited for it to end before asking. The printed phase names matched `workflow_run.created`.

*Run 2.* Same input, different results. Variation between runs is another sign to read the workflow, as is a phase that sits open while no thread is created, which also happened here. From the timings I guessed that my client was answering tool calls slowly and nearly patched it. I held off: timings record when phases and threads ran, not what the workflow had them waiting on, and the workflow should be read before any edit for quality, cost or speed, client-side edits included. The printout showed a phase that depended on a list that came back empty. I changed the system prompt and left the client alone.

*Run 3.* First run after that change, so I wanted the workflow again. The run may be paused after an interrupt, and the events don't show which state it is in. A paused run, an unclear state and a run that could take hours are the cases for not waiting. My small prompt fix is logged as an inference from events and threads.